A freelance developer building a booking tool for a yoga studio has written his "done" conditions as notes about database tables and function names, and several of them can only be checked after the others pass. His client cannot tell what she is approving. The write-spec skill, part of Anthropic's product-management plugin, addresses both problems in its tips for acceptance criteria. Each criterion should be specific about the expected behavior, not the implementation, and each should be independently testable. One format the skill offers is Given/When/Then, which describes only what the user does and sees:

```
- Given the admin has configured SSO for their organization
- When a team member visits the login page
- Then they are automatically redirected to the organization's SSO provider
```

Rewritten this way, each of his conditions names an outcome that can be checked alone.